**The Claude file upload example that uses an `api-key` header**

Among the curl examples for uploading a file to Claude, those for the direct API, Claude Platform on AWS and Google Cloud (Anthropic managed) all send `Authorization: Bearer`. One example differs by passing its credential in a header called `api-key`, and it targets a host under `services.ai.azure.com`. That example is for Microsoft Foundry, and it relies on the variables `ANTHROPIC_FOUNDRY_RESOURCE` and `ANTHROPIC_FOUNDRY_API_KEY`:

```bash
curl https://$ANTHROPIC_FOUNDRY_RESOURCE.services.ai.azure.com/anthropic/v1/files \
    -H 'Content-Type: multipart/form-data' \
    -H 'anthropic-version: 2026-10-21' \
    -H "api-key: $ANTHROPIC_FOUNDRY_API_KEY" \
    -F 'file=@/path/to/file'
```